**Worked example: reading one page of project attachments from the Claude Compliance API**

Suppose the list endpoint returned a project with the ID `claude_proj_abc123`. That ID, unchanged, is the `project_id` path parameter of List project attachments.

```bash
PROJECT_ID=claude_proj_abc123
curl https://api.anthropic.com/v1/compliance/apps/projects/$PROJECT_ID/attachments \
    -H 'anthropic-version: 2026-10-21' \
    -H "Authorization: Bearer $ANTHROPIC_COMPLIANCE_API_KEY"
```

The request sends `anthropic-version` and supplies the key from `ANTHROPIC_COMPLIANCE_API_KEY` as a bearer token. The endpoint also accepts an `x-api-key` header, which is optional and unused here.

An illustrative response:

```json
{
  "data": [
    {
      "id": "claude_file_abcd",
      "created_at": "2019-12-27T18:11:19.117Z",
      "filename": "document.pdf",
      "md5": null,
      "mime_type": "application/octet-stream",
      "size_bytes": null,
      "type": "project_file"
    },
    {
      "id": "claude_proj_doc_abcd",
      "created_at": "2019-12-28T09:00:00.000Z",
      "filename": "document.txt",
      "mime_type": "text/plain",
      "updated_at": null,
      "type": "project_doc"
    }
  ],
  "has_more": false,
  "next_page": null
}
```

Start with `type`, which tells the two kinds of attachment apart. The first entry is `"project_file"`, a binary file represented by a `ProjectFile` object. The second is `"project_doc"`, a plain text document represented by a `ProjectDoc` object.

Next, consider the order. `document.pdf` comes first because entries are sorted chronologically by `created_at` and it was created earlier. Had the timestamps matched, `id` would have settled the order.

Finally, `has_more` is false, so no records exist beyond this result set and no further request is needed.